**Q: I pay for Claude Pro and use Claude Code with it. I found the Privacy Center article "Does Claude use my team members' location?" Is that the one that applies to me?**

No, that article isn't written for your account. "Does Claude use my team members' location?" in the Anthropic Privacy Center covers commercial products, such as Claude for Work and the Anthropic API. Consumer products, meaning plans such as Claude Free, Pro and Max, have a separate article.

Using Claude Code doesn't move you into the commercial category. When an account on Free, Pro or Max uses Claude Code, it's still covered by the consumer article. Read the team members article if you're asking about an organization on Claude for Work or about the Anthropic API.